An Owner at a board-game distributor declines to hand out a token that could add or revoke trusted certificate authorities. The engineer, who installs with Helm, still needs claude.ai to reach a stock-level MCP server and doesn't mind a key sitting in the cluster.

In a Claude Enterprise MCP tunnel, the proxy (`mcp-proxy`) needs a server certificate from a certificate authority (CA) that the tunnel trusts. The option named "Your own CA" is meant for a deployment that can't have a setup token or can't have access to `api.anthropic.com`. The engineer creates the CA, and its key is in the deployment.

If the key had to stay outside, "Your own server certificate" would be the choice, and it comes first in the order of options. It is also required for `kubectl apply` and Kustomize.